**New to Claude Managed Agents here. My agent tried to use a tool and is now waiting for approval. How do I say yes or no from TypeScript?**

Send the session a `user.tool_confirmation` event. Set `tool_use_id` to the ID of the tool use event that paused, and set `result` to `"allow"` to approve the call or `"deny"` to reject it:

```typescript
await client.beta.sessions.events.send(session.id, {
  events: [
    {
      type: "user.tool_confirmation",
      tool_use_id: call.id,
      result: approved ? "allow" : "deny",
    },
  ],
});
```

In this snippet, `call` is the tool use event that you received from the session and `approved` is your user's answer. The method sits under `client.beta` because Managed Agents is in beta. If nobody is watching the run, answer `deny`; don't send `allow` for every paused call.